**Q: Surely there's an `interrupted` stop reason I can switch on in Claude Managed Agents (beta)? My UI should show "Stopped" instead of "Done."**

There isn't one. A turn cut short by a `user.interrupt` event ends with `stop_reason: end_turn`, exactly the value carried by a turn that finishes by itself. A drain loop, meaning the code that reads the event stream until the turn is over, cannot separate the two cases from `stop_reason` alone. Keep your own record at the moment you send the interrupt, as in this TypeScript example:

```ts
let interruptSent = false;

async function stop(sessionId: string) {
  await client.beta.sessions.events.send(sessionId, {
    events: [{ type: 'user.interrupt' }],
  });
  interruptSent = true;
}
```

When `end_turn` arrives, choose the label from `interruptSent`, then reset the flag before the next turn.